**Seeing mixed thread states at the cap**

Around the moment a multiagent session's spend hits its limit, you may observe one thread already halted while a second thread is still completing a model request it had started. In Claude Managed Agents (beta) this mix is expected. The budget covers the whole session, and the threads reach their pause separately. The halted thread is the one paused at `budget_reached`, and the other is finishing its in-flight request.